`using Anthropic;` begins the group of three SDK directives in C# code for the Claude Message Batches API. It is followed by `using Anthropic.Models.Messages;` and `using Anthropic.Models.Messages.Batches;`. These sit alongside `System`, `System.Linq` and `System.Threading.Tasks`. After the directives, a target-typed `new()` creates the `AnthropicClient` from the Anthropic C# SDK.

```csharp
using System;
using System.Linq;
using System.Threading.Tasks;
using Anthropic;
using Anthropic.Models.Messages;
using Anthropic.Models.Messages.Batches;

AnthropicClient client = new();
```